At a drone-mapping startup, each request to the coding assistant ends with the same pasted sentence asking for tests. The Java service appends it by string concatenation, and the developer wants the rule to be part of the assistant's standing instructions.

Those standing instructions are the system prompt of the agent in Claude Managed Agents. The Java SDK (beta namespace) replaces it through the `.system(...)` method of the `AgentUpdateParams` builder. The built params go to `client.beta().agents().update`, after the agent ID:

```java
import com.anthropic.models.beta.agents.AgentUpdateParams;

var params = AgentUpdateParams.builder()
    .version(agent.version())
    .system("You are a helpful coding agent. Always write tests.")
    .build();

var updatedAgent = client.beta().agents().update(agent.id(), params);
```

The new text takes the place of the old prompt, so it states the whole instruction, including the role. Since the agent object is immutable per version, this change is stored as a new version.